The SAP CAP MCP Server is a listing in the Claude marketplace on claude.com. It provides AI-assisted development of projects built on the SAP Cloud Application Programming Model, which is abbreviated CAP. According to its listing, the server enables searching in two places: CDS models and CAP documentation. The marketplace page for it carries an "Add to Claude" link.